Failure messages from an MCP tool should tell the reader how to recover, because the reader is the model. "Rate limit exceeded. Wait a minute before making more requests." is one such message from the SDK v2 Node/TypeScript guide in Anthropic's mcp-builder skill. Under v2 of the MCP TypeScript SDK, a handler delivers text like this either by throwing an error, whose `message` is used as the result text, or by returning a result with `isError: true`. Both routes yield what MCP calls a tool error.